In AWS SDKs, `projectIdentifier` is how a Claude request on Amazon Bedrock names the project of an end customer who uses Enterprise Frontier Safeguards (EFS). Each such customer of a platform is isolated in a Bedrock project of their own. Naming that project brings a restriction with it: the request can't use an application inference profile. The restriction covers any request that names an end customer's project.